Some Zoom Users endpoints have no `:master` scope in the Zoom plugin's granular OAuth scopes reference (repository anthropics/knowledge-work-plugins) and appear only in unsuffixed and `:admin` forms. Among them are listing a user's collaboration devices (`user:read:list_collaboration_devices`), getting collaboration device detail (`user:read:collaboration_device`), checking a user's PM room (`user:read:pm_room`) and checking a user email (`user:read:email`). Presence status belongs here too, read with `user:read:presence_status` and updated with `user:update:presence_status`.